**Using `/login` and `/remote-control` after a Remote Control login error**

`/login` and `/remote-control` are the two Claude Code commands that recover from a `Remote Control disconnected` login error. Run `/login` first to sign in to claude.ai again, then run `/remote-control` to reconnect the session. One group of messages needs only the first command: when the line ends with `run /login to restore Remote Control`, Claude Code reconnects on its own once you sign in. An example of such a line:

```text
Remote Control disconnected — OAuth token unavailable — run /login to restore Remote Control
```